**Questions and answers: Claude Code Remote Control errors whose meaning depends on version or timing**

Remote Control connects claude.ai/code and the Claude mobile app to Claude Code sessions on your own machine.

**An older install says `Remote Control is disabled by your organization's policy`. Is it really disabled?**
Not necessarily. Before v2.1.281, Claude Code showed that text when it couldn't fetch the policy and had no saved copy. Later versions report this state as "Couldn't verify your organization's policy for remote control".

**My organization turned Remote Control off mid-session and then allowed it again. Why do I still get the "disabled" message?**
Remote Control doesn't come back by itself, so you run `/remote-control` in the session or `claude remote-control` in the shell. Both can fail with the "disabled" message until Claude Code on your machine has fetched the changed policy. An open session fetches it about once an hour.

**My `claude remote-control` server shows `Session failed: spawn error:` with `ENOENT` and names a program file. Is that file the problem?**
Before v2.1.318, a missing working folder produced this error, naming a program file rather than the folder. Later versions print `Session failed: working folder not found:` with the path.

**What if the program file really is gone?**
When Claude Code finds no newer version to run, new sessions fail with an error such as `Session failed: program not found:`, or `Session failed: spawn error:` with `ENOENT`. Stop the server, install Claude Code again if `claude` doesn't run in your shell, and run `claude remote-control` once more. Before v2.1.318, new sessions failed like this even when a newer version was installed.